**Claude put a card with options in my Cowork project**

*A card with choices appeared in my project. Do I have to click one? And is everything frozen until I do?*

That card is Claude putting a choice to you. It appears where an organization deploys Claude Desktop with its own model provider and has turned on the project coordinator. You can answer in either of two ways: select an option on the card, or reply in the chat.

The first answer counts, so decide before you click or type. As for waiting, the whole project doesn't pause. Work that doesn't depend on your answer goes on in the meantime.